Hana's report-formatting skill lost a comparison, and she wants to know whether the agent even did what her skill said to do.

In the skill-creator plugin, the Post-hoc Analyzer agent checks this in Step 4, instruction following. For each execution transcript, winner and loser alike, it asks whether the agent followed the skill's explicit instructions, whether it used the skill's provided tools and scripts, whether it missed opportunities to leverage skill content, and whether it added unnecessary steps not in the skill. It gives a score from 1 to 10 and notes specific issues. The template's sample entry for a loser looks like this:

```json
"loser": {
  "score": 6,
  "issues": [
    "Did not use the skill's formatting template",
    "Invented own approach instead of following step 3",
    "Missed the 'always validate output' instruction"
  ]
}
```